# Reading a Claude Platform OAuth token response, field by field

Suppose a customer approved only `billing:attribution`, the Claude Platform OAuth scope that lets an app bill the customer's Claude organization for Claude API requests that the customer directs. (Claude Platform OAuth is a Beta Service: it can change and might not be suitable for production use.) After the code exchange, the token endpoint returns a body like this, with the token value replaced by a placeholder:

```json
{
  "access_token": "<token>",
  "token_type": "Bearer",
  "expires_in": 3600,
  "scope": "workspace:inference",
  "connection_id": "ocon_01HV9Z"
}
```

**`access_token`** authenticates as the app's operator service account. The charge still goes elsewhere: a request that carries it to `/v1/messages` or `/v1/chat/completions` is billed to the customer behind the connection. Only a listed set of endpoints accepts the token, and all others refuse it.

**`token_type`** is `Bearer`.

**`expires_in`** counts seconds and never exceeds `3600`. One hour is the upper limit, so schedule expiry from this number and not from a constant.

**`scope`** reads `workspace:inference` on every billing connection. It doesn't echo the requested scope. A later refresh must not send this value, or any `scope` parameter, back.

**`connection_id`** appears because this was the `authorization_code` grant. A refresh response omits it.

Two fields are missing. `refresh_token` is returned only when the customer approved `offline_access`, and `refresh_token_expires_in` is left out whenever `refresh_token` is. Had the customer approved both scopes, the refresh token would last up to 1 year from the code exchange, with `refresh_token_expires_in` giving the actual number of seconds. Refreshing doesn't push that limit back.

The four fields that both grants always return are `access_token`, `token_type`, `expires_in`, and `scope`.